**Q: I've built several Zoom integrations, and for my Contact Center web app I plan to key saved state on the engagement's ID. Does the Zoom plugin agree with that design?**

It does. The `contact-center/web` skill in the partner-built Zoom plugin (Anthropic's knowledge-work-plugins repository) lists "Persist state by `engagementId`" among its hard guardrails for Zoom Contact Center web integrations. The next guardrail tells developers to expect context switching and background app behavior. Your design should therefore allow for the context changing and for the app being in the background, with state stored under `engagementId`. The skill's quick links include `concepts/lifecycle-and-events.md` and `examples/app-context-and-state.md`.